**Q: What is brand.ai, and what does it have to do with Claude?**

Brand.ai is a small professional services company based in North America, and it built its AI-powered brand management platform on Anthropic's Claude Platform. Anthropic's customer case study on brand.ai describes a platform that takes static brand guidelines, the fixed documents that agencies have traditionally written for a brand, and turns them into dynamic "brand engines." Those engines are meant to keep a brand consistent across its touchpoints, the many places where people encounter it. The case study presents this as converting years of painstaking agency work into an instant system that still preserves a brand's human touch.